**Q: Endpoint and payload for posting a message as a bot in the Zoom plugin's chatbot example?**

The chatbot example in the partner-built Zoom plugin for Claude (anthropics/knowledge-work-plugins) POSTs JSON to https://api.zoom.us/v2/im/chat/messages, authorized with an `Authorization: Bearer` access token. The body carries four fields: `robot_jid` is the bot's own JID (its chat address), `to_jid` is the recipient, `account_id` is the account, and `content` is the message. Here is the core of `sendChatbotMessage(toJid, accountId, content)` in `utils/chatbot.js`, where `getChatbotToken()` is the example's helper that fetches the token:

```javascript
const accessToken = await getChatbotToken();

const body = {
  robot_jid: process.env.ZOOM_BOT_JID,
  to_jid: toJid,
  account_id: accountId,
  content: content
};

const response = await fetch('https://api.zoom.us/v2/im/chat/messages', {
  method: 'POST',
  headers: {
    'Authorization': `Bearer ${accessToken}`,
    'Content-Type': 'application/json',
  },
  body: JSON.stringify(body),
});
```